Having moved from a chip company to a developer-tools startup, Marco is surprised that his new colleagues rarely file patents. He wonders whether the urgency he learned at his old job applies here.

The invention-intake skill in Anthropic's claude-for-legal ip-legal plugin treats the competitive landscape as part of its strategic-value screen, and it separates two kinds. In patent-heavy landscapes, such as semiconductors and pharmaceuticals, the skill's guidance is to file early or lose the race. In patent-light landscapes, such as many open-source-heavy software segments, a company can sometimes skip patenting entirely and spend the money elsewhere. The word "sometimes" matters, because skipping is an option there and not a rule. If Marco runs `/ip-legal:invention-intake` on a disclosure, Claude checks the landscape alongside the company's patent strategy, and the attorney or agent responsible for patent prosecution decides what to file.